**Field reference: a cost row grouped by claude.ai project and project tag**

When a Claude Enterprise organization asks the Usage and Cost Analytics API (beta for this grouping) for cost by both project and project tag, the response's `data` list contains one row per pairing of project and tag value that has usage or cost. A project tag is a label on a claude.ai project; the table assumes its key is `cost_code`.

| Field | Meaning | Example |
| --- | --- | --- |
| `starting_at` | Start of the row's period | `"2026-11-01T00:00:00Z"` |
| `ending_at` | End of the row's period | `"2026-12-01T00:00:00Z"` |
| `group.claude_project_id` | The project | `"claude_proj_01KGp4eZNug9ri4kE35RSppq"` |
| `group.tags.claude_project.cost_code` | The tag's value | `"CC-4410"` |
| `cost.currency` | Currency | `"USD"` |
| `cost.amount` | Cost after discounts, before any credits | `"86400.000000"` |
| `cost.list_amount` | Cost at list prices | `"96000.000000"` |
| `cost.requests` | Requests | `3120` |

**Units.** Both amounts are decimal strings that count cents. The example row therefore cost $864.00 USD after discounts and $960.00 USD at list prices.

**Choosing an amount.** Departments should be charged `amount`, with the understanding that it might not equal the invoice. On a seat-based Enterprise plan, usage covered by seats appears in neither figure.

**Nulls.** A `null` project means the usage had no project, and a `null` tag value means it had no value for that key. Python code should not assume the nested tag objects are populated:

```python
cost_code = (row.group.tags or {}).get("claude_project", {}).get("cost_code")
```